**Holding content for a decision before Claude processes it**

To get an allow or deny decision ahead of Claude's processing, the content has to go out to a deciding server and an answer has to come back. An organization picks what gets checked, that content is sent to its AI security server, and the server returns a verdict. This exchange is the verdict round trip, and the feature built on it is Inference hooks. Availability is limited to Claude Enterprise organizations, and configuration needs the `organization:manage` permission, held only by the Owner and Primary owner roles. No round trip happens until **Enforce verdicts** is turned on.